Comparing IDs is the only way to learn which server-side calls are still outstanding in a Claude API response that stopped with `tool_use`. Gather the `tool_use_id` values of the result blocks in the response, then check each call's `id` against them. A match means the call is done; no match means it is not complete. The check applies to `server_tool_use` blocks and equally to the MCP connector's `mcp_tool_use` blocks.